A developer runs a Python agent that renders architectural walkthrough videos, and each render takes several minutes. Now and then the agent exits halfway through a job after a brief API overload, while a render is still going.

The agent uses async tools on the Claude Messages API: the application answers a slow tool call right away with a `tool_result` whose `status` is `"running"` and sends the final result later. The loop that does this has to survive while a call is running. The Python SDK's default is 2 retries, so a short overload can use them up and end the loop. Creating the client with more retries addresses this:

```python
import anthropic

client = anthropic.Anthropic(max_retries=10)
```

Ten retries usually take under a minute, or longer if the API says how long to wait.